To join a Zoom Video SDK session from React Native, an app must have settled its `sessionName`, `userName` and role type in advance, and it must hold a session JWT token that its backend generated. The SDK Key and Secret, which are the Video SDK app credentials, belong on the server. The partner-built Zoom plugin in the anthropics/knowledge-work-plugins repository sets out these requirements under the heading "Confirm Required Credentials" in its Video SDK React Native 5-Minute Preflight Runbook.